**Flash cards: access, data terms, errors and syntax for Managed Agents budgets**

A session budget is a hard dollar cap on one Claude Managed Agents session. A deployment can carry the same setting for the sessions it starts.

**Front:** Which beta header do session budgets need?
**Back:** `managed-agents-2026-04-01`.

**Front:** Where are they offered, and for which models?
**Back:** In beta on all Managed Agents models, on the Claude API, Claude Platform on AWS, and Claude Models on Google Cloud (Anthropic managed).

**Front:** Are they HIPAA eligible?
**Back:** No, and neither is any other Managed Agents sub-feature.

**Front:** Are they eligible for zero data retention (ZDR)?
**Back:** No, except for self-hosted Managed Agents under Legacy ZDR.

**Front:** How long is a session transcript kept, and which endpoints do these data terms cover?
**Back:** Sessions are stateful, so it persists until you delete it. The terms cover `/v1/agents`, `/v1/sessions` and `/v1/environments`.

**Front:** Name the five budget rejections and their status.
**Back:** All are 400: new work sent at or over the budget, a cap at or below consumed list cost, a budget added or re-added to a session, a bad `amount` or `currency`, and a budgeted create that references an unpriced model.

**Front:** Clear a deployment's budget from the CLI, Python, TypeScript and Ruby.
**Back:** `--budget null`, `budget=None`, `budget: null`, `budget: nil`.

**Front:** Do the same in C#, Java and Rust.
**Back:** `Budget = null`, `.budget(Optional.empty())`, `.budget(Nullable::Null)`.

**Front:** And in Go and PHP?
**Back:** Go takes `Budget: param.NullStruct[anthropic.BetaManagedAgentsBudgetLimitParam]()`. PHP takes `requestOptions: ['extraBodyParams' => ['budget' => null]]`.